**Leaf version: set by the log, permanent per leaf**

The leaf version of a new entry depends on which version the organization's log is currently writing, whatever the event contains. This applies to the Access Transparency transparency log, in beta on the Claude Compliance API, where a leaf is the entry for one event. After a log begins writing `0x02`, for example, each new leaf is `0x02`, including events without `user_profile_id`, until the log moves to the next version. Written leaves are never altered and hold their version for good. A single log can therefore contain several versions.